**Audience and prerequisites of "Model Context Protocol: Advanced topics"**

"Model Context Protocol: Advanced topics", a Claude Academy course, is aimed at engineers who build production Model Context Protocol (MCP) servers and need to understand the protocol's advanced capabilities. Two things are expected before starting: a basic understanding of MCP servers and clients, and familiarity with async programming patterns.